**Q: What kinds of things did the support-desk as-tool plan hand back to other teams to decide?**

The as-tool plan in anthropics/single-agent-loop-kit ends with open questions for owners. The orders and shipping teams are told that two router prompt lines, `router.md:17` and `router.md:18`, contradict each other, and are asked which behaviour is wanted for "when will it arrive" when the customer gives only an order number. The returns team is asked whether `create_return` should refuse an ineligible order itself, so that the prompt line `returns.md:15` stops being the only guard. For the account team, the question is whether `get_account` and `update_shipping_address` can return a masked address. The plan also asks who owns the router prompt, since the repo records no owner, and whether the two-day trace window (2026-09-01 to 2026-09-02) is typical traffic.